Grant officers at a small foundation ask an agent for a summary of each funding application, and the agent saves it as a Markdown file. After the move to Claude Opus 5, the files arrive with extra sections and repeated recaps. The developer had already shortened the chat replies, so the long files are a surprise.

File length is a separate matter from conversational verbosity. Reports, Markdown documents and summaries that Claude Opus 5 writes to disk are often longer than on prior models. A product that includes documents authored by Claude should therefore carry its own length calibration in the prompt:

```text
Match the length of written documents to what the task needs: cover the substance, but do not pad with filler sections, redundant summaries, or boilerplate.
```

The wording ties length to the task, so the substance of each application stays covered while the padding goes.